**How to move an existing Claude API integration to Claude Fable 5.2**

An integration written for another Claude model can carry settings that Claude Fable 5.2 rejects or does not offer. Work through these steps before sending it traffic.

1. **Set the model ID.** On the Claude API the ID is `claude-fable-5-2`. On Amazon Bedrock (bedrock-runtime) it is `global.anthropic.claude-fable-5-2`.

2. **Search for forced tool use.** Forced tool use means a `tool_choice` whose type is `any` or `tool`. Claude Fable 5.2 answers either type with a 400 error, so both have to come out of the requests sent to this model.

3. **Remove the sampling parameters.** Leave `temperature`, `top_p`, and `top_k` out of the request. Some values of these three parameters produce a 400 error on Claude Fable 5.2, and the recommended practice is to omit all of them. Check shared helper functions as well as call sites, since a default added in one place reaches every request.

4. **Drop any logic that switches thinking off.** Adaptive thinking, in which the model decides how much to think, is always on for Claude Fable 5.2 and cannot be disabled. It is also the only thinking mode that the model has. Extended thinking, the manual `budget_tokens` mode, belongs to earlier models.

5. **Use effort where the old code managed thinking.** The effort parameter sets how deeply Claude Fable 5.2 thinks. Its default on the Claude API is `high`.

Anthropic publishes a migration guide for Claude Fable 5.2 that covers what changes when the starting point is Claude Fable 5.1 or a Claude Opus model.